Calls to an Anthropic-schema client tool, with the bash tool as the common example, can't be async on the Claude Messages API. The application can't answer them with a running result (`status: "running"`) and send the outcome later. An agent on Claude Opus 4.8 or a newer model that runs slow commands this way needs a custom tool for them, such as:

```json
{
  "name": "run_tests",
  "description": "Run the test suite of one package. A run takes minutes.",
  "input_schema": { "type": "object", "properties": { "package": { "type": "string" } }, "required": ["package"] }
}
```

The request also has to declare the wait tool.